Priya runs infrastructure for a small design agency. She keeps her cloud setup in version-controlled files, and she wants the ceiling on what her team can spend with Anthropic to live there too, reviewed like any other change.

The Anthropic Terraform provider, installed from the source address `anthropics/anthropic`, has a resource for this: `anthropic_beta_spend_limit`. It represents a configured spend limit, which is a cap on metered spend for one scope and period. The provider is public beta pre-release software, so breaking changes may require updates to her configuration.

Two arguments are required: `amount`, the size of the cap, and `scope`, what the cap applies to. Two are optional: `period`, the window the limit resets over, and `betas`, extra values for the `anthropic-beta` header.

```terraform
resource "anthropic_beta_spend_limit" "example_beta_spend_limit" {
  amount = "50000"
  scope  = { user = { user_id = "user_01WxYzAbCdEfGhJkMnPqRsTu" } }
  period = "monthly"
}
```